**Do project tag filter values show up in request logs?**

*If I filter a cost report by a project tag, does the value travel in the URL? Can I avoid that?*

It does. In the Usage and Cost Analytics API's project tag beta (header `analytics-usage-cost-2026-08-24`), a filter's keys and values are part of the URL, so they can appear in request logs. This filter exposes both `cost_code` and `CC-4410`:

```
tags[claude_project][cost_code][]=CC-4410
```

To keep the value out, group by the tag instead, and use the returned rows that have the value you want:

```
group_by[]=tags.claude_project[cost_code]
```

Two caveats apply. The key, `cost_code` here, is still in the URL. Also, the request must now stay within the limits on grouping by project or project tag, which don't apply to requests that only filter.